**Notion and its alternatives as a knowledge base**

Confluence, Guru and Coda are named as other options, while Notion is the product whose server ships with Anthropic's productivity plugin from the knowledge-work-plugins GitHub repository. All four belong to the same connector category. When the plugin's files need to refer to the user's tool in that category without naming a product, they write the knowledge base placeholder, `~~knowledge base`.